**A migration review should not demand new compaction code**

Reviewers checking a Claude API harness for preserved-thinking problems often find history compaction that edits earlier turns ahead of replayed `thinking` blocks. Presenting a rewrite as required overstates the case. An acceptable outcome is a measurement of the current scheme, a choice between `error` and `drop_block` as the `prefix_mismatch_behavior`, and a written record of that choice. For teams that do want keep-tail or background compaction in append-only client-side form, the prerequisite is on-demand compaction, beta `compact-2026-09-04`.